The owner of a small bicycle repair shop recorded ten minutes of himself talking about winter maintenance. He wants the rambling parts removed, words on screen, a tighter shot of his face and a few animated titles. He isn't sure in what order that work would happen if he did it through a conversation.

The Claude marketplace listing for AI Producer by OpusClip, a connector for editing videos with AI, lays out the sequence. First he uploads the footage. Next he directs the edits in chat, and the listing names four kinds: cuts, captions, reframing and motion graphics. Those cover all four of his wishes. Finally he opens the AI Producer preview, where the listing says he can refine the video or export it. So the direction happens in the chat, and the finishing touches and export happen from the preview.